After a retailer shut down its old nightly batch system, nobody cleaned up the account that had been created for it in the Anthropic organization. Luca, a site reliability engineer, wants a Go script that inventories such accounts and retires the leftover one.

Service accounts are listed in the Anthropic Go SDK with `client.Organization.ServiceAccounts.List`, which calls GET /v1/organizations/service_accounts with an `anthropic.OrganizationServiceAccountListParams` query and returns `*pagination.PageCursor[anthropic.ServiceAccount]`. Retiring one is done with `client.Organization.ServiceAccounts.Archive`, which takes the service account ID and no body. It sends POST /v1/organizations/service_accounts/{service_account_id}/archive and returns a `*anthropic.ServiceAccount`.

```go
page, err := client.Organization.ServiceAccounts.List(ctx,
	anthropic.OrganizationServiceAccountListParams{})
if err != nil {
	return err
}
// pick the leftover account from page, then:
archived, err := client.Organization.ServiceAccounts.Archive(ctx, serviceAccountID)
```